**Our app has a few code paths that create sessions. After moving the agent to `always_ask`, which ones should I audit?**

Look for two patterns. In Claude Managed Agents on Amazon Bedrock (beta), an agent update doesn't reach a new session that names an older agent version, or one that overrides the agent's tools.

For a path pinned to an older version, have it name the updated one. For a path with a tools override, fix the override itself, because it replaces the agent's tools. It needs `{"type": "always_ask"}` on the toolset's `default_config.permission_policy` (Java, PHP: `defaultConfig.permissionPolicy`; C#, Go: `DefaultConfig.PermissionPolicy`) and on each per-tool `configs` (C#, Go: `Configs`) entry that names another policy.